The mean is the right aggregation, or method of combining per-case scores, when a Claude Platform eval asks about typical-case quality. It is the weaker choice for rare high-stakes behaviours such as data deletion or irreversible actions, because easy cases dilute it. For those behaviours, fail-on-any or worst-case aggregation reflects what matters better, so pick the method according to the question that the eval has to answer.